**The `claude-api` skill's Managed Agents examples**

The `claude-api` skill in Claude Code contains examples for Managed Agents, and version 2.1.290 (October 5, 2026) revised them in two ways. First, the examples began turning off the web tools unless the agent needs them. Second, they switched to using the `auto` permission policy. Both changes were made to the skill's examples.